**What Fingerprint captures**

Fingerprint is a device intelligence platform used for fraud prevention, and it offers a connector in the Claude marketplace. According to its listing there, it captures device intelligence signals that include bot detection, VPN usage, browser tampering and visitor behavior. These signals are gathered on a site's highest-risk pages and actions, with login, checkout and account creation given as examples.